**A cost figure that looks too low**

A logistics company routes Claude Desktop on third-party (3P) through its own gateway, which gives one model an opaque alias. Dana, the platform administrator, notices that people who use that alias heavily see a suspiciously small cost above the message box.

That text is the status line, printed by the program set in `sessionStatusLine` (Claude Desktop 4.4212.0 or later) from the `cost.total_cost_usd` value in its JSON input. A model ID that can't be matched to a Claude model, such as an opaque gateway alias, adds nothing to that sum. Nothing in the input shows that the sum is partial, so her program can't flag it.

The fix is to give the alias a rate in `inferenceModelPricing`. Only usage after that change counts, so the alias's earlier turns stay out of the sum.